**Where the URLs that `web_fetch` may fetch come from**

Three sources can contribute URLs for an agent's `web_fetch` tool: custom tools' results, the results of the `web_search` and `web_fetch` tools, and the text of user messages. The Anthropic Terraform provider reports each one as a read-only attribute of the `anthropic_beta_agents` data source:

```
client_tool_results
server_tool_results
user_input
```

The parent block holding all three is `items.tools.agent_toolset_20260401.configs.web_fetch.url_sources`.